**Where to put a short runbook for Claude Tag**

A team with a brief list of standing answers and no connected docs app can still have Claude Tag reply from that list in Slack. The entire runbook fits in one field that works without any connection, and each new session in the channel receives what it says. Open the channel's Configure page and enter the guidance, or the complete short runbook, under **Channel instructions**.